Sofia builds internal tools for a retail chain and is writing a small HTTP wrapper that retires bot identities in the company's Claude organization. She needs to decide which request headers her wrapper should expose and whether to make them mandatory.

Her wrapper targets Archive Service Account, one of the Claude API's beta organization endpoints, which archives a service account (a named non-human identity in the organization) with `POST /v1/organizations/service_accounts/{service_account_id}/archive`. The endpoint accepts two headers that are both optional:

- `anthropic-version` takes a string, such as `2026-10-21`.
- `anthropic-beta` takes an array of AnthropicBeta values.

Sofia can model the first as an optional string and the second as an optional list. Authentication is a separate matter and is required. The request must carry an OAuth access token with the `org:admin` scope, and an Admin API key is not accepted.